**Decision Guide: Which Terms Apply to a Claude for Education Account?**

Several documents can look relevant to someone using Claude at a university. These questions sort out which one to consult.

**First, which product is the account on?** Claude Free, Pro and Max are consumer products. Claude for Education, which is tied to a university's Claude for Education partnership, belongs with Claude for Work and the Anthropic API as a commercial product. The rest of this guide covers Claude for Education only.

**Do you want the terms that govern use of the account?** Look to the agreement between Anthropic and your university. That agreement governs use of a Claude for Education plan account, and your Claude for Education administrator is the contact for its details.

**Are you about to rely on the Anthropic Consumer Terms of Service?** They do not apply to use of the Claude for Education plan where Anthropic acts as the data processor.

**Are you about to rely on Anthropic's Privacy Policy?** The answer depends on Anthropic's role:

| Anthropic's role | Status of the Privacy Policy |
|---|---|
| Data controller, in providing Claude services to the university | Describes how Anthropic collects, uses and shares personal information |
| Data processor, for use of the Claude for Education plan | Does not apply |

**Do you want rules on how you may use Claude for Education at your institution?** Check your university's policies. A university may maintain internal policies of its own about Claude for Education usage, and those are the place to find that guidance.